Monthly patching at a salmon farm means restarting the containers that link its feeding-schedule server to claude.ai, and the on-call engineer wants to know which one to stop first and how long to allow. The reference Compose file for a Claude Enterprise MCP tunnel already encodes both answers:

```yaml
  mcp-proxy:
    restart: unless-stopped
    stop_grace_period: 35s

  tunnel-client:
    depends_on:
      mcp-proxy: {condition: service_started, restart: true}
    restart: unless-stopped
    stop_grace_period: 70s
```

Because of `depends_on`, Compose stops the tunnel client before the proxy and restarts the client together with the proxy. Each grace period is longer than the service's own timeout. The client's 70s exceeds `drain_timeout` in its config, which is 60s in the reference config. The proxy's 35s exceeds `shutdown_timeout`, which is 30s. If the engineer raises either timeout, she keeps the matching `stop_grace_period` above it.